**I'm about to label a batch of Claude agent eval cases "too hard" because nothing passes them. Anything to rule out first?**

Rule out a broken environment. Confirm that it has what each task requires: installed dependencies, the fixtures the case expects, and services the agent can reach. When every variant fails a case because a package is missing, that case measures the environment and says nothing about the model or prompt.

Keep one distinction in mind while you check. Some tasks include a deliberate obstacle, placed there on purpose as part of the test. Those are different from accidental gaps, so ask whether the case's author meant the obstacle to be there before treating it as an environment fault.